**I want an agent to find every Markdown file in a folder, spot a misspelled product name, and fix it. Do I need to build tools for that in Claude Managed Agents?**

The built-in file operations cover the whole job. Claude Managed Agents (in beta) gives Claude five of them: read, write, edit, glob, and grep. In your example, glob finds files by a name pattern, grep searches their contents for the misspelling, read opens each match, and edit corrects the text. Write is available if you also want a new file that lists the changes.

All five act on files in the sandbox, the place where a session runs. Depending on how you configure the environment, that is an Anthropic-managed cloud sandbox or a self-hosted sandbox on your own infrastructure.